# Questions and answers on skill-creator's benchmark.json

*These answers cover the file that Benchmark mode writes in skill-creator, a skill in Anthropic's claude-plugins-official GitHub repository.*

**Where is the file, and what is in it?**
It is saved as `benchmarks/<timestamp>/benchmark.json` and has the top-level keys `metadata`, `runs`, `run_summary` and `notes`.

**How can a reader tell which evals were run, and how often?**
The `metadata` object answers both. `evals_run` lists eval names or IDs, and `runs_per_configuration` gives the number of runs per config. The same object records `skill_name` and the `timestamp` at which the benchmark was run. In the schemas reference's example, `evals_run` is `[1, 2, 3]` and `runs_per_configuration` is 3.

**Are the models recorded?**
The example's `metadata` includes `executor_model` and `analyzer_model`, along with `skill_path`.

**What identifies one run?**
An entry in `runs[]` has `eval_id`, a numeric identifier; `eval_name`, a human-readable name that becomes the section header in skill-creator's viewer; `configuration`; and `run_number`, an integer counting 1, 2, 3 and onward. Its measurements sit in a nested `result` object. The example run also lists `expectations`, each with `text`, `passed` and `evidence`.

**Why does `notes` appear twice?**
The example shows a `notes` list inside a run, with remarks like "Used 2023 data, may be stale". The top-level `notes` field is separate and contains the analyzer's freeform observations.

**What does the analyzer comment on?**
The sample notes cover an assertion passing 100% in both configurations, which may not differentiate skill value; an eval with high variance (50% ± 40%), which may be flaky or model-dependent; table extraction expectations that without-skill runs consistently fail; and added execution time set against an improved pass rate.